Taking back a queued message was added to Claude Code on the web in the 2.1.269 release of September 11, 2026. The feature applied to cloud sessions and worked before Claude read the message. A user could remove the message from the queue, press Esc, or press Up, and in each case the text returned to the message box.